For AI agents to operate with the same shared understanding as an organization's teams, DataHub's listing in the Claude marketplace points to curated knowledge as the means. Runbooks and FAQs fall into this category, and so do business definitions and vocabularies. Bringing that material to agents is one of the functions that the listing attributes to the DataHub MCP server.